**What must exist before the sandbox objects are installed**

Installing the `cma-sandboxes` Helm chart from anthropics/anthropic-cli creates sandbox objects in a namespace, but it brings neither the controller for them nor the resource types. You provide both in advance, either by using the GKE add-on or by installing the upstream controller, which needs its extensions as well. The component that both routes deliver is the Agent Sandbox controller.